**The Claude Tag Slack workspace data source in Terraform**

The Anthropic Terraform provider, which is in public beta and may have breaking changes, manages an Anthropic organization and its Claude Managed Agents resources as code. One of its data sources is `anthropic_beta_claude_tag_slack_workspace`. It represents a Slack workspace that the organization has connected, either the workspace itself or through its Slack Enterprise Grid. It returns the settings that the workspace stores or, when `include_inherited` is used, the settings that apply in it.

The schema has four optional arguments: `betas`, `find_one_by`, `id` and `include_inherited`. It also has five read-only attributes: `created_at`, `settings`, `slack`, `sources` and `updated_at`.

Two of the read-only attributes work as a pair. The `settings` block contains six values: `enabled`, `environment_id`, `guest_policy`, `instructions`, `model` and `reply_mode`. The `sources` block gives, for each of those settings, the settings level that its value comes from. The `slack` block holds Slack's own identifier for the workspace.

Requests from this data source always carry `experimental-claude-tag-2026-10-21` in the `anthropic-beta` header, so a configuration does not need to supply that value. The `betas` argument is a list of strings, and its values are sent in addition to that fixed value and to any `betas` configured on the provider.